A financial adviser wants to tell a client how expensive a stock looks against the profits analysts expect over the coming year, and he wants to be sure what "expected profits" means in the report he was sent.

Reports built from the S&P Global plugin's earnings-preview-beta template (in the anthropics/financial-services repository) answer this with NTM P/E, the next-twelve-months price-to-earnings ratio. It equals the current price divided by NTM EPS, and the template defines that denominator: "NTM EPS = sum of next 4 quarterly consensus mean EPS estimates." Those estimates come from S&P Capital IQ through this call:

```
get_consensus_estimates_from_identifiers(identifier='[TICKER]', period_type='quarterly', num_periods_forward=4)
```

The template's appendix example sums Q4'25E, Q1'26E, Q2'26E and Q3'26E, each linked to its own reference row. The multiple therefore rests on consensus means added quarter by quarter.